**The food truck's text line stops making sense**

Customers text a food truck to ask where it's parked, and a small service replies by sending whatever comes first in Claude's response. That shortcut worked on Claude Sonnet 5.5 with thinking turned off. After the owner's developer moved to adaptive thinking on Claude Sonnet 5.6, some customers got no usable answer, yet every API call succeeded.

The cause is in how the service reads responses. On Claude Sonnet 5.6, a response can start with `thinking` blocks, so the first block isn't always the reply meant for the customer. The API treats this as a normal response and returns no error, which is why monitoring stayed quiet.

The fix is to update the reading code so that it handles leading `thinking` blocks and looks past them for the answer. Turning thinking back off isn't possible on Claude Sonnet 5.6.